Self-improving agents in Claude Managed Agents rely on a memory system with two parts that operate at different times. During the work itself, each agent captures what it learns, which is the job of the memory feature. Between sessions, that memory gets refined, kept current, and supplied with learnings shared across agents, which is the job of the feature Anthropic calls dreaming.